# Troubleshooting: Presenting the AI Fluency for pK-12 Train the Trainer Deck

These entries cover the "Deck and facilitator guide" lesson of the Claude Academy course "AI Fluency for pK-12: Train the Trainer", where facilitators present the workshop slides to pK-12 educators.

**The slides show, but the key points and activity instructions do not.**
That material is the facilitator guide, and it appears through speaker notes. Toggle the notes on, and the key points and activity setup for each slide display right below it as you present.

**Clicking Next repeatedly is too slow to reach a later part of the workshop.**
Open the "Jump to section" menu. It is one of three ways to navigate the deck, alongside the Back and Next buttons and the keyboard's arrow keys.

**The details added to "Meet your facilitator" are missing.**
This slide can be personalized, and the personalization is stored in the facilitator's browser. Check whether you are presenting from the browser in which you made the edits.

**The room has no internet connection.**
Before the session, use the lesson's Download menu. It saves the deck and the facilitator guide as a PDF or an HTML file, which allows you to present offline.

**Paper handouts are needed.**
The same Download menu covers this case, since the saved files can be printed as handouts.